`its recorded path` in a Claude Code worktree message calls for one of two recoveries. If you can't open a folder on that path, restore your access to the folder. Otherwise, recreate the worktree, the separate git working directory for the session, at a local path. The location has to be local because Claude Code doesn't resume into a worktree at a network path.